**`model_binding_mismatch` after a switch away from Claude Fable 5.2**

`reason: "model_binding_mismatch"` marks a thinking block that the API dropped because the receiving model can't read it. It appears in the response's `input_transformations` list, once for each dropped block, when the request carries the `thinking-binding-controls-2026-08-01` beta header. Such drops occur when a router switch, client-side retry or classifier refusal fallback moves a conversation from Claude Fable 5.2 to another model, Claude Fable 5.1 included. The request succeeds, and the dropped input tokens aren't billed. Cost and latency can still rise on the first turn after the switch.